An Enterprise member who can add and remove approved Claude Desktop extensions may still be unable to switch the restriction on or off. This happens when the member's custom role sets **Libraries** to **Can manage**, a setting that covers the contents of the list and not its toggle. Turning the restriction on falls to an Owner on Team and Enterprise plans or, on Enterprise, to a custom role with **Owner access**. The feature with this split is the desktop extension allowlist.